**Q: My Python worker for a Managed Agents self-hosted sandbox passes `workdir="/workspace"`. I was counting on that folder appearing by itself on startup. Do I need to prepare anything?**

Yes, create the directory yourself first. `EnvironmentWorker` is the SDK worker for Claude Managed Agents (beta) self-hosted sandboxes, available in the Python, TypeScript and Go SDKs, and `workdir` sets its working directory in Python. With this argument, the working directory is `/workspace`:

```python
workdir="/workspace"
```

That directory has to be present already when the worker starts. Put its creation ahead of the worker launch in whatever procedure sets up your sandbox, and only then call the worker's `.run()`.